An investor at a private credit fund has spreadsheets for the numbers but no systematic way to get through a deal's contracts, amendments and side letters, each hundreds of technical pages long. Hebbia built Matrix for this qualitative work. The reasoning is that the information giving finance customers an edge usually sits in unstructured, proprietary documents, which have been harder to analyze at scale than the structured, quantitative data finance already models well. For a credit deal, Matrix analyzes the credit agreement, amendments and side letters and extracts the full covenant package, covering both financial terms and operating restrictions. In another use, Matrix works through a data room of thousands of documents, finding the relevant signal, citing it, and drafting each section of an investment memo.